A translation service has started hand-writing infrastructure code for the buckets that will hold retained Claude prompts and responses from its publisher clients. The developer is guessing at what the buckets need.

She can stop guessing. For Enterprise Frontier Safeguards (EFS) platforms on Claude models on Google Cloud (Google managed), in beta (Preview), the bucket setup comes as a Terraform module. The Anthropic account team sends it once the organization is approved as an EFS platform, meaning a company cleared to offer EFS to its own customers. She unpacks the archive into a folder named `module`:

```bash
mkdir module && tar -xf download.tar -C module
```

Next she checks the files in the way `module/cms-setup/README.md` describes. Her own `main.tf` later sits next to the `module` folder and points to `./module/cms-setup`.